**Handoff memo: middleware in our Java, Rust and Go Claude services**

You are taking over three services that call Claude through the Anthropic SDK. Each registers two middleware, `first` and `second`. A middleware is a function that intercepts requests on their way to the HTTP client and responses on their way back.

**Registration at client creation**

- Java chains a call per middleware: `.addInterceptor(first).addInterceptor(second)`.
- Rust chains in the same manner: `.middleware(first).middleware(second)`.
- Go supplies both as arguments: `option.WithMiddleware(first, second)`.

**What "next handler" means in this code**

Every middleware is given a next handler to forward the request to. In `first`, the next handler is `second`. In `second`, the last of the chain, the next handler sends the request using the HTTP client. Responses come back in the opposite order, `second` and then `first`, and the calling code receives its result once the last attempt is over.

**The forwarding call**

Java passes two arguments: `nextClient.execute(request, requestOptions)`. Rust and Go pass one: `next.run(request)` and `next(req)`. If you borrow logic from a team on another language, expect a second argument only in C#, which writes `next(request, cancellationToken)`. The rest forward the request alone: `call_next(request)` in Python, `next(request)` in TypeScript, `$next($request)` in PHP and `call_next.call(request)` in Ruby.

**Models**

The services target Fable and Mythos models. Middleware supports `claude-fable-5`, `claude-fable-5-1` and `claude-fable-5-2` in the Fable family. In the Mythos family it supports `claude-mythos-preview`, `claude-mythos-5`, `claude-mythos-5-1` and `claude-mythos-5-2`.